**Okay, slightly confused here. My colleague finished creating our Claude Platform organization while we were on a call, I went straight to the linked cloud account and refreshed it, and the portal claims there's no organization. How soon should I try again?**

Give it a few minutes, and then click **Refresh** again on the same linked cloud account in Anthropic's Verification Portal. That is the remedy for “No Claude Platform organization was found for this account” when the organization was created recently, which matches your situation.

The advice to wait is tied to that condition of a newly created organization. If the message persists, contact your Anthropic account team or Anthropic support, and tell them your organization's name, the account's ID, and the exact message.